At a game studio, the IT administrator Tomasz has written a careful company list of what Claude Code may run without asking. He then notices that developers keep adding their own approvals in personal and project files, and those take effect alongside his list. That is the default: Claude Code combines permission rules from every settings level.

The key for his problem is `allowManagedPermissionRulesOnly`. An administrator sets it to limit which permission rules from developers' settings apply. Permission rules are the entries that pre-approve, deny, or require approval for specific Claude Code actions.

Placement matters. `allowManagedPermissionRulesOnly` is a managed-only key, meaning that only managed settings, the administrator-deployed tier ranking above user and project settings, can set it. Tomasz therefore adds it to the managed settings he deploys, not to a repository's `.claude/settings.json` or a developer's `~/.claude/settings.json`.